Every request or just one? That decides how a Swift app asks Claude for `xhigh` or `max` effort through Apple's Foundation Models framework, whose named reasoning levels end at high. For a lone request, pass `.custom("xhigh")` or `.custom("max")` as the reasoning level. For all requests, pick a level that the model supports and set it once, knowing that it will override the framework's per-request hints. In Claude for Foundation Models (beta), that setting is `fixedEffort:`, shown here for Claude Opus 5.5:

```swift
let model = ClaudeLanguageModel(name: .opus5_5, auth: auth, fixedEffort: .xhigh)
```